Managing the current user's Zoom team chat channels spans three kinds of work. Channels get created, updated, joined, left, deleted or batch deleted. Members get invited, removed singly or in batches, promoted to administrators or batch demoted. Mention groups get created, updated, deleted, and have members added or removed. The Zoom plugin in Anthropic's knowledge-work-plugins repository lists these APIs under the classic OAuth scope "View and manage current user's team chat channels", which is `chat_channel:write`.